A trade journalist covering banking technology asks a narrow question: if Claude is installed in a company's own data center, does the text sent to it, or the text it returns, travel anywhere else?

For Claude via AWS AI Factories, Anthropic says inference, meaning the running of the model on a request, happens entirely in the customer's own data center. As a result, prompts and outputs stay on premises by default. Anthropic illustrates this with a hypothetical bank in a country where regulations require account records to remain in its own data centers. That bank could work with Claude on fraud prevention or anti-money laundering investigations that need to correlate sensitive financial activity across millions of transactions. The journalist should keep the words "by default" and report the bank as an example, not a named customer.